`write:connector_requests` is the scope that an Admin API key needs in order to call Approve Connector Request. That endpoint belongs to the beta Connectors API for Claude Enterprise organizations, and it enables a directory connector and approves the members waiting on it. An Admin API key carrying this scope is the credential that the endpoint accepts.